**WebFetch in `claude -p` and the Agent SDK**

`claude -p` runs and Agent SDK runs of Claude Code start in Manual mode. In those runs, a tool call that needs approval is denied, and that includes a WebFetch call to read a web page. There are two fixes: start the run in auto mode, or add a WebFetch allow rule for the domain, for example:

```json
{
  "permissions": {
    "allow": ["WebFetch(domain:example.com)"]
  }
}
```